"About a hundred times cheaper" is what a warehouse-software developer has written next to his plan for an inventory-reconciliation agent built on the Claude API. The agent runs dozens of turns per task, and each turn resends the system prompt, tool definitions and all earlier turns. He plans to stop paying full price for that repetition.

Prompt caching is the right lever: it does not stop the resending, but it reprices already-cached input to the model's cache-read rate. His estimate still needs a sanity check. Anthropic's published range for caching on Claude agent loops is a several-fold cost reduction at high cache hit rates, and that range bounds any estimated caching ceiling. A hundredfold figure is far outside it, so he rechecks the calculation. Current figures are on Anthropic's Cost Optimization page; they are directional, and only validation runs on his own workload confirm a number.